**I need to send Claude a PDF's text and a spreadsheet export together. How should I label them so it knows which is which?**

Give each file its own `<document>` tag. Inside it, use a `<source>` subtag for where the text came from and a `<document_content>` subtag for the text itself. Other metadata can get subtags too. The query follows the documents:

```xml
<documents>
  <document index="1">
    <source>annual_report_2023.pdf</source>
    <document_content>
      {{ANNUAL_REPORT}}
    </document_content>
  </document>
  <document index="2">
    <source>competitor_analysis_q2.xlsx</source>
    <document_content>
      {{COMPETITOR_ANALYSIS}}
    </document_content>
  </document>
</documents>

Analyze the annual report and competitor analysis. Identify strategic advantages and recommend Q3 focus areas.
```

Replace the double-brace placeholders with your content. This structure is part of long context prompting (20k+ tokens) for current Claude models, including Claude 4.6 and later models and Claude Haiku 4.5.